**Q: If I pick where Claude runs inference, have I also picked where my data is stored?**

No, those are two different controls. Data residency on Claude Platform is split in this way:

- **Inference geo** controls where model inference runs, meaning where the model processes requests.
- **Workspace geo** controls where data is stored at rest.

The names help: inference geo is about computation, and workspace geo is about storage. When a question concerns the place a request is processed, inference geo is the relevant control. When it concerns the place stored data is kept, look at workspace geo.